**There's a `user.custom_tool_result` with an error in my stream that I never sent, and my real answer had no effect. What happened?**

The server probably closed the call before you answered, which it can do in Claude Managed Agents sessions with async tools. It writes an error result for the closed call, and for a custom tool that takes the form of a `user.custom_tool_result`. Any later answer is ignored.

A close happens when the server ends a script, taking that script's open calls with it. Examples are a `user.interrupt`, which ends all scripts on the threads it reaches, and the agent ending the script. The server also closes a waiting call when you remove its tool from the primary thread's agent; in that case the script continues.